**`registerAppTool()` and global entry points**

`registerAppTool()` in the MCP Apps SDK is where developers who use that SDK supply a tool's `_meta` object. Passing it a `_meta` that holds both `ui.resourceUri` and an `openai/ui` object with a `global` item in its `entrypoints` list marks the tool as a global entry point. Claude can then list the remote connector's MCP App on the Artifacts page, where people open it without asking Claude. The object to pass has this shape:

```json
{
  "ui": { "resourceUri": "ui://example/home" },
  "openai/ui": { "entrypoints": [{ "type": "global" }] }
}
```